**Q: I added the built-in toolset to my Claude Managed Agents agent without setting any permissions. I assume it's locked down until I grant something?**

The default goes the other way. In Claude Managed Agents (beta), the pre-built `agent_toolset_20260401` toolset, which lets an agent write code, read files and search the web, has a default permission policy of `always_allow`. That policy applies unless you configure one yourself. You can see it in the response when you create the agent, under the toolset's `default_config`:

```json
{
  "type": "agent_toolset_20260401",
  "default_config": {
    "permission_policy": { "type": "always_allow" }
  }
}
```

If `always_allow` isn't what you want for this agent, you need to configure a permission policy explicitly.